Darnell inherited an integration from a contractor. Its URLs for looking up skill revisions end in long numbers such as `1759178010641129`, and he wonders whether to replace them with the version IDs that another service at his company uses.

The numbers come from a beta header. In the Claude API's Get Skill Version endpoint, `GET /v1/skills/{skill_id}/versions/{version}`, requests that carry the `skills-2025-10-02` beta header identify a skill version by its Unix epoch timestamp, for example "1759178010641129", instead of by version ID. Darnell should check whether the inherited code sends that header. If it does, the timestamp is the right value for the `version` path parameter. For requests without the header, `version` takes a version ID, or the literal `latest` for the skill's most recent version.